Documents reach a property-management back office in three forms: leases on the server's disk, council notices at public web addresses, and inspection notes generated in memory. Its Java code writes everything to a temporary folder first so that only one upload path to Claude Platform is needed.

That detour can go. The Anthropic Java SDK accepts all three as an `InputStream` given to `value(...)` on the builder of `MultipartField`, the class that carries file content:

```java
InputStream fromDisk = Files.newInputStream(Paths.get("/path/to/file.pdf"));
InputStream fromUrl = URI.create("https://example.com/path/to/file").toURL().openStream();
InputStream fromMemory = new ByteArrayInputStream("content".getBytes());

FileUploadParams params = FileUploadParams.builder()
    .file(
        MultipartField.<InputStream>builder()
            .value(fromUrl)
            .filename("document.pdf")
            .contentType("application/pdf")
            .build()
    )
    .build();

FileMetadata fileMetadata = client.files().upload(params);
```

To upload a lease or an inspection note instead, swap in `fromDisk` or `fromMemory` and set the file name and content type to match.